One Skill can be fully online, fully offline, or somewhere in between, and the product it runs in makes the difference. Fully online describes Claude Code, which gives a Skill the same connectivity as other programs on the user's computer. Fully offline describes the Claude API. On claude.ai, user or admin settings produce any of three results: full, partial or no access. These are the network rules among the runtime environment constraints for Agent Skills.